Priya runs IT for a 40-person architecture firm where everyone signs in to their work tools with a Microsoft account. The staff now use Claude, and she wants them to reach it with that same account instead of a separate login.

Single sign-on (SSO) with Microsoft Entra ID fits her goal. Entra ID, formerly called Azure Active Directory, can act as the identity provider for Claude, meaning the service that confirms who a user is at login. This setup applies to Claude Team plans, Enterprise plans, and Console organizations. A Console organization must have a parent organization to qualify.

Priya's firm is on a Team plan, so she can proceed. She begins the SSO setup flow at claude.ai/admin-settings/identity, keeps it open next to the Entra Admin Center, and adds Claude there as an enterprise application.